Rafael is a nursing student with a job interview next week, a long daily commute and a pile of chores. His hands are usually occupied, and ideas slip away before he can type them.

Claude's voice mode suits these moments: he speaks, and Claude answers aloud. It is in beta on the Free, Pro, Max, Team and Enterprise plans and is built to work best from a phone. In the iOS or Android app, he taps the sound wave icon next to the microphone, picks a voice and starts talking.

He can get a briefing on his day while getting ready, explore a topic while commuting, exercising or doing chores, think out loud to develop an idea, rehearse the interview or another important conversation, and capture thoughts as they arrive. These conversations count toward his plan's regular usage limits.